A tutoring app written by Yusuf has two memory needs. Within a lesson, the agent must remember what the student said a minute ago. The next day, the student should be able to continue the same conversation. On the OpenAI Agents SDK, client-managed Sessions and the server-managed `conversation_id` hold conversation state, and Yusuf needs their counterparts for Claude.

The Claude Agent SDK for Python has one for each. Client-managed Sessions map to reusing the same `ClaudeSDKClient`, the context manager that runs the agent, so Yusuf keeps one client for all turns of a lesson. The server-managed `conversation_id` maps to `resume=session_id`, which provides durable resume, so he saves the session ID and passes it when the student returns.

The place where state lives changes in the port: `conversation_id` is managed by the server, while `resume=session_id` is disk-backed.